To see when Anthropic has assumed a role that grants access to an Amazon S3 bucket, an Enterprise Frontier Safeguards (EFS, in beta) customer can check the logs of their own account. Every occasion on which Anthropic assumes one of the customer's roles is recorded there. For customer-owned storage on Amazon S3, the service that holds this record is AWS CloudTrail.